# Briefing: Books and Records Under Rule 204-2

**Origin of this summary.** It follows the "SEC Compliance Checklist for Client-Facing Content" (`sec-compliance-checklist.md`), a reference file for the compliance skill in Anthropic's Claude for Financial Advisors plugin. That checklist captures the rules as of July 2026 and calls for verification against current SEC guidance in high-stakes reviews. Recordkeeping sits among its later topics, alongside language red flags, template disclosures, broker-dealer rules and a verdict rubric.

**What is kept.** Rule 204-2 is the SEC's books and records rule. As the checklist summarizes it, an adviser retains:
- a copy of every advertisement;
- communications relating to advice given, or to the receipt or disbursement of funds or securities;
- backup that substantiates material claims of fact;
- the questionnaires or surveys behind ratings;
- written agreements with promoters.

**For how long, and where.** Retention runs for 5 years, counted from the end of the fiscal year of last use or dissemination. Records stay in an easily accessible place, and for the first 2 years they stay in an appropriate office of the adviser.

**Enforcement focus.** The checklist uses the term off-channel communications for business messages sent by personal text, WhatsApp or personal email that the firm's archive does not capture. It describes them as a major SEC enforcement focus and cites a multi-billion-dollar sweep across broker-dealers and registered investment advisers (RIAs). Its instruction is that all business communications must occur on approved, archived channels.